# Code Review: A Python Summarizer for Organization Settings Updates

The Python function below takes one parsed `ClaudeOrganizationSettingsUpdated` activity from the Compliance API endpoint `GET /v1/compliance/activities` and prints selected changes.

```python
def summarize(activity):
    for u in activity["updates"]:
        if u["type"] == "web_search_api_settings":
            print(u["current_value"]["domain_filters"]["blocked_domains"])
        elif u["type"] == "batches_download_ui_visibility":
            print("visible" if u["current_value"] else "hidden")
```

**Comment 1: nullability.** In the `updates` array, `current_value` and `previous_value` are optional and nullable, so direct indexing can fail. For `web_search_api_settings`, `domain_filters` may itself be null, and both `allowed_domains` and `blocked_domains` are optional arrays of strings that may be null.

**Comment 2: missing switch.** The web search value also has the boolean `is_enabled`, which the function ignores. The output should also avoid calling the filters search-only, because the web_search and web_fetch tools share them.

**Comment 3: web fetch is skipped.** The web fetch API setting has its own type, `web_fetch_api_settings`, with object values.

**Comment 4: visibility is not a boolean.** It is `"all"`, `"none"`, `"selected"`, `"unspecified"` or null, and the non-empty string `"none"` is truthy in Python, so the code prints "visible" for it. The companion type `batches_download_ui_enabled_workspace_ids`, an array of workspace ID strings, is not handled either.

```python
def summarize(activity):
    for u in activity["updates"]:
        kind, cur = u.get("type"), u.get("current_value")
        if kind == "web_search_api_settings" and cur:
            filters = cur["domain_filters"] or {}
            print(cur["is_enabled"], filters.get("allowed_domains"),
                  filters.get("blocked_domains"))
        elif kind in ("web_fetch_api_settings",
                      "batches_download_ui_visibility",
                      "batches_download_ui_enabled_workspace_ids"):
            print(kind, u.get("previous_value"), "->", cur)
```